**Overall work first, reasoning depth second**

Tuning a request to Claude Opus 4.5 involves two decisions taken in sequence. The opening decision concerns the task as a whole: how much work should the entire response get? The follow-up concerns reasoning alone: how many tokens of thinking does the required depth call for? In the Claude API the first answer becomes the effort level and the second becomes `budget_tokens`, and the two are used side by side. Note that Anthropic-operated platforms have deprecated Claude Opus 4.5.